A podcast transcription company is launching a show-notes generator on the Claude API and wants to know how fast it can turn up the volume on one model without being refused.

The governing number is the ramp limit, which caps the growth of token usage. For a given model, it is the organization's highest per-minute usage in the recent past plus an allowance called a step. In each minute, usage can go as far as one step above that recent peak. Successful usage raises the peak, and the ramp limit climbs with it. The climb ends at the organization's rate limit, where the ramp limit stops rising.

For the launch, the team should add no more than one step of traffic per minute. The step differs by model and can change, and the 429 error message usually states it.